**The final report refers to things I was never shown**

*Beginner here. After dozens of tool calls, Claude Fable 5 gave me a reply full of arrows, low-level detail and mentions of ideas I hadn't seen. Did I lose messages somewhere?*

What you describe matches a known behavior of the model. In extended or agentic conversations, with many tool calls and a large working context, Claude Fable 5 can write text that is difficult to follow. Typical forms are dense shorthand chained with arrows, deep implementation detail, references to thinking the user never saw, and overly technical phrasing.

The mitigation is a communication-style addendum: extra instructions in your prompt about how to write for the user. For instance, tell the model its final summary is for a reader who saw none of the intermediate work.